A vice president supervising two junior bankers wants to know in what order an acquisition analysis will come together, so that she can review each stage instead of waiting for the finished file.

The merger-model skill in the investment-banking plugin of Anthropic's anthropics/financial-services repository sets out a seven-step workflow:

1. Gather inputs on the acquirer, the target and the deal terms.
2. Purchase price analysis.
3. Sources and uses, which sets the funding beside the spending.
4. Pro forma EPS (accretion/dilution), meaning the combined company's earnings per share against standalone.
5. Sensitivity analysis.
6. Breakeven synergies.
7. Output.

The price and the funding are settled before the earnings effect is calculated, and the sensitivities and breakeven come afterward. The last step delivers an Excel workbook and a one-page merger consequences summary for a pitch book.